# Tutorial: An Event Handler for Claude's Raw Stream, Written in TypeScript

This tutorial builds a small handler for a program that calls the Claude API over raw HTTP and therefore receives Server-Sent Events (SSE). It assumes that the JSON from each `data:` line has been parsed into an object. The goal is to note the message identifier and print the reply's text as it arrives.

```typescript
let messageId = "";

function handle(payload: any) {
  if (payload.type === "message_start") {
    messageId = payload.message.id;
  } else if (
    payload.type === "content_block_delta" &&
    payload.delta.type === "text_delta"
  ) {
    process.stdout.write(payload.delta.text);
  }
}
```

Trace it against a reply that has one text block.

`message_start` comes first. Its data looks like `{"type":"message_start","message":{"id":"msg_...","type":"message",...}}`, so the identifier is one level down, inside the `message` object, and the first branch stores it.

`content_block_start` follows, with the data `{"type":"content_block_start","index":0,"content_block":{"type":"text","text":""}}`. It announces a block of type `text` whose string is still empty. The handler has nothing to print and ignores it.

`content_block_delta` brings the content. For `{"type":"content_block_delta","index":0,"delta":{"type":"text_delta","text":"Hello"}}`, both conditions hold and `Hello` is written out. Checking `delta.type` matters because only a `text_delta` holds reply text in `delta.text`.

The remaining events arrive as `content_block_stop`, then `message_delta`, and last `message_stop`. This handler passes over all three.

Printing is done with `process.stdout.write()` on purpose. Streamed output should always be flushed so that it shows up immediately, and this is the recommended call for that in TypeScript.